After finishing the document, a reader should be able to answer five questions. What does the company do, and how does it make money? How good is the management team, and what is its track record? Where does the company stand competitively? How large is the market opportunity? Which key risks need considering? Enabling that understanding is listed among the success criteria for Task 1 (Company Research) in the initiating-coverage skill, which Anthropic publishes for equity research in the `anthropics/financial-services` GitHub repository.